The cost endpoint of the legacy Usage and Cost API, `/v1/organizations/cost_report`, isn't offered on Claude Models on Google Cloud (Anthropic managed), where only the usage endpoint is available. Cost data for that platform comes from two other places: the Usage and Cost Analytics API, which is in beta, and the **Cost** page in the Claude Console.